If a design needs sessions that use memory stores, running them in your own sandbox on Anthropic's Google Cloud platform won't work. That is one limit of self-hosted sandboxes, which are in beta on Claude Models on Google Cloud (Anthropic managed). Two more affect the worker. Its identity comes from Google Cloud credentials in place of an environment key, and its code has to call the Environments Work endpoints directly, since the SDK worker helpers and the `ant beta:worker` command are unsupported.